Which model will fail loudly? A youth soccer league's scheduling assistant shortens old turns, and its volunteer developer is comparing Claude models on the Claude API to learn what that edit will trigger.

The preserved-thinking check requires each replayed `thinking` block to match the `system` prompt, `tools` and earlier messages that produced it. How reliably a mismatch returns a 400 depends on the model:

- Claude Fable 5.2, Claude Mythos 5.2 and the 5.6 models enforce it for every account, with no record-only mode.
- Claude Mythos 5.1 enforces it by default.
- On Claude Fable 5.1, Claude Opus 5.5, Claude Sonnet 5.5 and Claude Haiku 5.5, with `prefix_mismatch_behavior` unset, a failing request might or might not get the 400.

For that last group, one result promises nothing about later requests, and a request that sets `prefix_mismatch_behavior` opts in to enforcement.